**A tool definition has to change in conversations that are already running on Claude Sonnet 5.6. Do I send the override on one request only?**

Keep it on until the conversation ends. By default, Claude Sonnet 5.6 returns a 400 error when anything before a returned thinking block has changed. To override that, send the `thinking-binding-controls-2026-08-01` beta header with this configuration:

```json
"thinking": {
  "type": "adaptive",
  "block_binding": { "prefix_mismatch_behavior": "drop_block" }
}
```

The API then drops the thinking blocks that fail the check and reports them in the response's top-level `input_transformations` array. Java and PHP use `prefixMismatchBehavior` and `inputTransformations`; C# and Go use `PrefixMismatchBehavior` and `InputTransformations`. Dropping blocks can raise output tokens, so use `"drop_block"` only as a stopgap while you make conversations append-only.